**My CLI meets the 1.30.0 minimum and agents apply fine. Am I set to add a vault the same way?**

Check the version first. `ant apply` itself requires CLI version 1.30.0 or later, but vault files have a higher floor of 1.34.0, so successfully applying agents doesn't show that vault files are supported on your install.

On 1.34.0 or later, declare the Claude API vault as a YAML file in the `vaults/` directory. It has just two possible fields: `display_name` and, optionally, `metadata`. The smallest file is one line:

```yaml
display_name: Review vault
```

Save it as something like `vaults/review.yaml`, run `ant apply` from the repository root, and commit the updated `claude-lock.json`.